**Q: Where do I set how much my Claude Agent SDK agent can do without asking first?**

Use the permission mode option: `permissionMode` in TypeScript and `permission_mode` in Python. It controls what the agent can do without approval, and it goes in the options object you pass when the session starts (`Options` in TypeScript, `ClaudeAgentOptions` in Python).

The mode can also change while a session runs, provided you started the session with streaming input. In TypeScript the setter is on the object that `query()` returns, and in Python it is on `ClaudeSDKClient`:

```typescript
await session.setPermissionMode("acceptEdits");
```

```python
await client.set_permission_mode("acceptEdits")
```

Pre-approving particular tools is a separate option, `allowedTools` / `allowed_tools`.